What is the least that must be sent to define an agent in the Claude Managed Agents beta? Two things: what to call it and which model it runs on. The label needs at least 1 character and can have at most 256. The model can be given as a plain string like `"claude-opus-5-6"`, or as an object whose `id` holds the model and which may add `speed`, `effort` and `inference_geo`. These two values are the `name` and `model` fields, the only required ones in a CreateAgent request.